Multiply the dollar figure by 100 when setting a spending limit for a Claude Managed Agents (beta) session, then write the result in quotes. Five dollars becomes `"500"` and twenty-five dollars becomes `"2500"`; writing `"25"` would mean 25 cents. The string goes in the `Amount` field of `MaxListCost`, beside `Currency = "USD"`, within the `Budget` that C# code sends at session creation, the only time a budget can be attached.

```csharp
var session = await client.Beta.Sessions.Create(new()
{
    Agent = agent.ID,
    EnvironmentID = environment.ID,
    Budget = new() { MaxListCost = new() { Amount = "2500", Currency = "USD" } },
});
```